# Where the tab list goes in a TypeScript class

An auction-monitoring service keeps one tab per lot. Its developer wants Claude told which tabs exist and what has changed, and is looking for a method to override.

In the Anthropic TypeScript SDK's browser toolset (beta), a custom driver for Claude's browser use tool supplies this required state report as a constructor option, `browserState`, passed to `super`. The function lists every open tab with `tab_id`, `title`, `url` and `active`, and gives `state_changes`, which covers what changed since the last report. Because the subclass fills in that option itself, it can omit it from the options type that callers see. `Backend` is the developer's own browser wrapper.

```typescript
class MyBrowser extends BetaAbstractBrowserToolset20260801 {
  constructor(
    private backend: Backend,
    options: Omit<BetaBrowserToolsetOptions, "browserState"> = {}
  ) {
    super({
      ...options,
      browserState: () => ({
        tabs: backend.tabs().map((tab) => ({
          tab_id: tab.id,
          title: tab.title,
          url: tab.url,
          active: tab.id === backend.active
        })),
        state_changes: backend.drainChanges()
      })
    });
  }
}
```